**Q: I figured every Claude Code install sends crash and error reports unless you turn them off. Is that how it works?**

Not every install does. Claude Code error reporting is on only when all four of these conditions apply:

* You sign in with a Claude Pro, Max, or Ultra subscription.
* You're running Claude Code v2.1.198 or later.
* You're connecting directly to the Claude API.
* Your organization doesn't have a zero data retention or HIPAA agreement.

If any single condition fails, error reporting is off. A Max subscriber on a version older than v2.1.198 sends no error reports, for example. When all four apply and you want to opt out, set `DISABLE_ERROR_REPORTING=1`.